**Two of us disagree. She says an eval must load skills the way the app really does, and I say paste them into the system prompt. Who's right?**

Both of you, about different questions. An eval can deliver a skill or instruction file to Claude in two valid ways. Appending it directly into the system prompt isolates "is the content good?". Loading it through the app's real skill-discovery path, the mechanism your app uses to surface skills, also tests "does the model find and use it?".

Settle which question you want answered, then check that the eval runner is wired the same way. The `/claude-api hillclimb` workflow asks for this choice whenever the tuning target is a skill or instruction file.